# How to Add a Workflow Checklist to an Agent Skill

Use this procedure when an Agent Skill directs an agent through several steps. An explicit checklist lets the agent keep track of its progress and keeps it from skipping steps. The benefit is greatest when steps depend on one another or when a validation gate, a check placed between steps, sits in the sequence.

**1. List the steps in order.** For form processing, the sequence is to analyze the form, create a field mapping, validate that mapping, fill the form and verify the output.

**2. Attach a script or file to each step.** Each line names what the agent runs or edits.

**3. Write the steps in `SKILL.md`, the skill's core instruction file, as markdown checkboxes under "Progress:".**

```markdown
## Form processing workflow

Progress:
- [ ] Step 1: Analyze the form (run `scripts/analyze_form.py`)
- [ ] Step 2: Create field mapping (edit `fields.json`)
- [ ] Step 3: Validate mapping (run `scripts/validate_fields.py`)
- [ ] Step 4: Fill the form (run `scripts/fill_form.py`)
- [ ] Step 5: Verify output (run `scripts/verify_output.py`)
```

Four of these five steps call a script, and Step 2 has the agent edit `fields.json`. Step 3 checks the mapping before Step 4 fills the form.

**4. Compare execution traces across test cases.** An execution trace records the steps the agent took, which the final output alone does not show. While iterating on the skill, lay the traces from different test cases side by side and look for logic the agent invents afresh each run. Building charts, parsing a specific format and validating output are typical examples.

**5. Bundle repeated logic.** Such repetition signals that you should write a tested script once and place it in the skill's `scripts/` directory.